Claude Tag is the Anthropic product that brings Claude into a team's Slack workspace. Once it is in the workspace, team members hand Claude work by tagging it in Slack. The product is intended for work that belongs to the team, and delegation happens in the open so that everyone stays in the loop. After a task has been handed over, people can steer and correct Claude Tag.